Key expiration is an option offered when you create an API key or an Admin API key in the Claude Console, on the API keys page or the Admin keys page. You pick a preset, enter a custom duration, or select Never. The option launched on July 8, 2026, and keys that already existed then are unaffected.